On the wall of a catering-quote startup hangs a chart of Claude capabilities per cloud, each marked with a green or red sticker. An intern asks which color to use for an entry that nobody has verified.

Two colors are too few, because Claude feature availability by platform has four statuses:

- **GA**: for example, citations on Google Cloud Vertex AI.
- **Beta**: for example, context editing on Microsoft Foundry.
- **Not supported**: for example, web fetch on Amazon Bedrock.
- **Unconfirmed**: not verified either way at the time of writing, such as token counting for Claude Fable 5.2 and Claude Mythos 5.2 on Amazon Bedrock.

A red sticker on an unconfirmed entry would claim that the feature is unsupported, and a green one would claim that it works. Neither has been established, so the intern should give those entries their own color.